A support lead at an appliance maker keeps seeing the agent confuse two warranty types. He drafts a sentence to add to its core instructions and asks how to get it in.

His company uses the `CONTRIBUTING-skills.md` template from Anthropic's single-agent-loop-kit, where those instructions are the system prompt and only the central agent team edits them. The template says to open a request with the failing eval task that motivates the change, meaning a scored test case that the agent currently gets wrong.

His sentence may never be added. The central team will first try to fix the failure with a skill (a piece that the agent loads on demand), a tool result or a deletion. In the template's words, "New sentences in the system prompt are the last resort." His first step is to attach the failing warranty task.